"How would this fit with what we already have?" is what a corporate development reader is thinking while reading a target's description. A copied Capital IQ (CIQ) company summary is ruled out; Claude is told to write one paragraph, not two, of 4-6 sentences on what the products do and solve, how the technology is built at a high level, what sets the company apart, who buys from it and where its strategy is heading. Overlaps and complements should stand out. This paragraph is the Business & Product Overview in the S&P Global tear-sheet skill's Corp Dev profile.